# Markdown or JSON: two output formats for one MCP tool

The mcp-builder skill in Anthropic's anthropics/skills repository includes a Python MCP Server Implementation Guide for building MCP (Model Context Protocol) servers. The guide recommends that a tool support more than one output format, so that the caller can choose between text for a person and data for a program. The choice is a string enum, exposed as a field on the tool's Pydantic input model, which is the class that validates the tool's parameters:

```python
from enum import Enum

class ResponseFormat(str, Enum):
    '''Output format for tool responses.'''
    MARKDOWN = "markdown"
    JSON = "json"

class UserSearchInput(BaseModel):
    query: str = Field(..., description="Search query")
    response_format: ResponseFormat = Field(
        default=ResponseFormat.MARKDOWN,
        description="Output format: 'markdown' for human-readable or 'json' for machine-readable"
    )
```

A caller who omits `response_format` gets Markdown. The two formats follow different rules:

| Aspect | Markdown | JSON |
|---|---|---|
| Purpose | Human-readable output | Machine-readable output for programmatic processing |
| Structure | Headers, lists and formatting, with related information grouped logically | Complete, structured data with consistent field names and types |
| Metadata | Verbose metadata is omitted | All available fields and metadata are included |

The sharpest contrast is in how much gets returned. When a user record has profile images in several sizes, the Markdown version shows only one image URL, while the JSON version keeps every available field.

Two presentation rules apply to Markdown. Timestamps are converted from epoch values into a readable form such as "2024-01-15 10:30:00 UTC". Display names appear with their IDs in parentheses, as in "@john.doe (U123456)".